**Looking up a project document's details without its text**

Sometimes only the facts about a project document are needed: what it is called, who created it, how large it is. The Claude API has a compliance endpoint that returns exactly this kind of metadata and leaves out the content body. That endpoint is Get project document metadata, reached with a GET request to the path below.

```
GET /v1/compliance/apps/projects/documents/{document_id}/metadata
```